The CTO of a small travel-booking startup wants AI coding agents to work in her company's repository, but she is unsure what to prepare first. She asks what an agent actually needs before it can understand the code and tell whether a change it made works.

Anthropic's article "The path to an AI-native SDLC: where and how to start" (December 17, 2026) names two needs. The first is context about the code. The second is deterministic checks, such as tests and lint rules, which show whether the agent's work is correct. Context lets an agent read the codebase, and the checks let it verify what it did. The article adds that the approach to providing them should match the type of codebase, with one approach for modern apps that change often and another for legacy apps and monorepos.